"Forum-Derived Top Questions (Meeting SDK)" is a reference file in the meeting-sdk skill of the Zoom plugin, a partner-built Claude plugin in Anthropic's knowledge-work-plugins GitHub repository. Its path is `partner-built/zoom-plugin/skills/meeting-sdk/references/forum-top-questions.md`. The file is a checklist of what developers repeatedly ask about the Zoom Meeting SDK, and it covers the Web, Mobile, Desktop and Linux versions of that SDK.